**My token usage query already works. I assume the dollar-cost version has a whole different set of filters I have to learn?**

No. In the Usage and Cost Analytics API (beta), `GET /v1/organizations/analytics/cost` accepts the same filters, dimensions, and time buckets as `GET /v1/organizations/analytics/usage`. A `models[]` filter, a `group_by[]` list, or a `time_bucket_width` value carries over unchanged.

Check `order_by` when you port the query, though. On the cost endpoint it accepts three values: `amount` (the default, meaning cost after discounts and before credits), `list_amount` (cost at list prices), or `time`. The usage endpoint's ranking metrics, such as `total_tokens` and `requests`, aren't in that list. Each row also carries its metrics in a `cost` object where the usage endpoint has a `usage` object.